Task 4 of the initiating-coverage skill, in Anthropic's `anthropics/financial-services` repository, sets a specification that every chart file must meet. Each file is 300 DPI for print quality and 6-10 inches wide, the standard size for embedding in Word. The background is white for a professional appearance, and the format is PNG for lossless quality. Each file must be ready for immediate embedding in Word.